Before her operating systems course starts, Lena sets up her MacBook for C assignments. She uses Claude Code and wants error reports and formatting for her C files, and she already has Homebrew, the macOS package manager, installed.

The clangd-lsp plugin for Claude Code, from Anthropic's `anthropics/claude-plugins-official` repository, provides the clangd language server for C and C++. Its README gives the macOS installation in two steps. The first installs the `llvm` package through Homebrew:

```bash
brew install llvm
```

The second adds the package's `bin` directory to PATH, the list of folders the shell searches for programs:

```bash
export PATH="/opt/homebrew/opt/llvm/bin:$PATH"
```

Lena runs both. The package name to remember on macOS is `llvm`, and the README pairs the install command with the PATH line rather than stopping after `brew install`.